A developer on a real-estate listings assistant must tell the cloud team exactly which edit will let Anthropic past a company rule that blocks outsiders. The bucket is for customer-owned storage in Enterprise Frontier Safeguards (EFS), a Claude Platform beta, and the rule is a resource control policy (RCP) that denies AWS STS actions to principals outside the AWS organization.

The edit adds Anthropic's account as `aws:PrincipalAccount`, beside `aws:PrincipalOrgID` under `StringNotEqualsIfExists` in the Deny statement:

```json
{
  "Sid": "EnforceOrgIdentities",
  "Effect": "Deny",
  "Principal": "*",
  "Action": ["sts:*", "s3:*", "kms:*"],
  "Resource": "*",
  "Condition": {
    "StringNotEqualsIfExists": {
      "aws:PrincipalOrgID": "o-exampleorgid",
      "aws:PrincipalAccount": "804820989669"
    },
    "BoolIfExists": { "aws:PrincipalIsAWSService": "false" }
  }
}
```

When the statement already lists accounts under `aws:PrincipalAccount`, the team puts `804820989669` into the existing list. It should not add a second line.